**How do I see what Claude has scheduled in a channel? I just set something up in Claude Tag and want to make sure it took.**

Ask Claude to list the channel's routines, which is the Claude Tag name for recurring work that runs on a schedule. You can ask in plain language:

```
@Claude what routines do you have set up in this channel?
```

Or you can send the short command:

```
@Claude !scheduled
```

Either one lists the routines in that channel, and anyone in the channel can use them. After creating a new routine, read the list and confirm that it shows what you meant.